Consider a platform that appends formatting instructions to each user message before sending a customer's request to Claude. When that customer holds the bucket and the request leads to a Safety Case, the customer's team can read those instructions. They appear beside the rest of the user message, tool calls and their results, and Claude's responses in the readable copy that Enterprise Frontier Safeguards (EFS) calls a Transcript.